`sessions.events.list` is one of two ways to read outcome evaluation events in Claude Managed Agents (beta), and `sessions.events.stream` is the other. Both give access to the session's standard event stream. An outcome is a rubric-graded task started with `user.define_outcome`, and its grader reports through `span.outcome_evaluation_start`, `span.outcome_evaluation_ongoing` and `span.outcome_evaluation_end`. Those three types appear alongside the usual `agent.*` and `session.*` events, so a client that watches the session tells them apart by their `type` value.